How many images must carry the forward proxy's certificate authority (CA) when an MCP tunnel in Claude Enterprise uses a setup token? With TLS interception and the tunnel client exempt, the answer is one, `tunnel-gateway`. With all connections inspected, it's both `tunnel-gateway` and `tunnel-client`. The counts stay the same for a running install whose setup token is already revoked, provided that the setup component created the install's CA. Without the forward proxy's CA, running setup again later can fail.